A direct connection, for Claude Desktop on Windows with a non-Microsoft OpenSSH client such as Git for Windows, is one where the SSH configuration gives the host no jump host, `ProxyCommand`, `KnownHostsCommand`, `PKCS11Provider`, or `SecurityKeyProvider`, and has no `Match exec` line. The term matters because, with such a client, Claude Desktop asks the user for a password, a one-time code, or a key passphrase only on a direct connection. Those prompts also need a working `ssh-keygen.exe` beside the client.